**`between_tools`: a thinking type that the Models API reports**

`between_tools` is a value for the `type` of a request's `thinking` setting on the Claude API. Sending it turns off up-front thinking:

```
thinking: {type: "between_tools"}
```

On October 15, 2026, the Models API gained a matching entry, `capabilities.thinking.types.between_tools`. From that date, both the list endpoint `GET /v1/models` and the single-model endpoint `GET /v1/models/{model_id}` reported, model by model, whether this thinking type is accepted.